To keep a "Designers" team consistent across three fashion labels, a developer plans to create it three times in Claude Enterprise and run a nightly job that copies membership between the copies. Each label is a linked organization under one parent organization.

The copying job isn't needed. Claude Enterprise groups belong to the parent organization, and its linked organizations share them, so one "Designers" group serves all three labels.

Two Enterprise Admin API key scopes act on these shared groups:

* `read:rbac_groups` reads groups and their members.
* `write:rbac_groups` creates, renames and deletes groups, and adds and removes group members.

A tool that both inspects and edits membership needs the two scopes, because the write scope doesn't cover read endpoints. Renaming or deleting a group changes the one group that all three labels share. Only the primary owner can select these scopes.